**My word-game app hides the answer in the system prompt. Will compaction on Claude Sonnet 5.6 leak it, or forget that it's secret?**

The default prompt addresses both risks without guaranteeing the result. For threshold compaction (the beta `compact_20260112` edit in the Claude Messages API), the default summarization prompt on Claude Opus 5.6 and Claude Sonnet 5.6 gives three rules:

1. Leave out values that the system prompt or system messages say not to reveal.
2. Keep the rule that protects each value.
3. What the user shared, such as the player's guesses, may be included.

A summary can still contain confidential values, so never show it to players or other end users. Setting `instructions` replaces this default, and your own prompt should then give the same rules.